Remote cameras show up fine in Priya's Windows design-review tool, but when an architect presents his screen, the presentation pane stays blank. She had copied her video code and swapped in the user's share canvas.

In the Zoom Video SDK for Windows, that shortcut fails. The Zoom plugin guide in Anthropic's knowledge-work-plugins repository warns that share subscription is different from video subscription. Video comes from the user object, but this call does not work for a remote share:

```cpp
// WRONG - Don't use user->GetShareCanvas() for remote share!
user->GetShareCanvas()->subscribeWithView(hwnd, ...);  // Won't work!
```

Priya must instead handle the `onUserShareStatusChanged` callback and use the `IZoomVideoSDKShareAction` it passes in, an object that represents one specific share stream. From it, `pShareAction->getShareCanvas()` returns the canvas to subscribe to her share window.